**Audit walkthrough: four model strings found in an old repository**

A search through a repository that calls Claude Models on Google Cloud (Google managed), the Claude offering that Google operates within Agent Platform, turns up four model strings. Each has an `@` followed by a date, but they don't share one status.

| String found | Model | Status |
| --- | --- | --- |
| `claude-opus-4-1@20250805` | Claude Opus 4.1 | Deprecated |
| `claude-opus-4@20250514` | Claude Opus 4 | Deprecated |
| `claude-sonnet-4@20250514` | Claude Sonnet 4 | Deprecated |
| `claude-haiku-4-5@20251001` | Claude Haiku 4.5 | Not marked deprecated |

The fourth deprecated ID, which this repository doesn't use, is `claude-opus-4-5@20251101` for Claude Opus 4.5. Claude Haiku 4.5 shows that a date suffix alone doesn't signal deprecation.

**How urgent is the work?** Google decides the lifecycle dates on this offering, and they can differ from the schedule of the Claude API. The auditor looks up each model's current retirement date on Google Cloud's "Anthropic Claude models on Agent Platform" page.

**What can replace the Sonnet string?** The Sonnet IDs without a deprecation mark are `claude-sonnet-5-6` (Sonnet 5.6), `claude-sonnet-5-5` (Sonnet 5.5), `claude-sonnet-5` (Sonnet 5) and `claude-sonnet-4-6` (Sonnet 4.6). None has a date. If the team also wants a newer Haiku, Claude Haiku 5.5 is `claude-haiku-5-5`.

**Who edits the Opus calls?** Claude Code can migrate the code to a newer model when given this command:

```text
/claude-api migrate this project to the latest Claude Opus model
```